**I'm new to Managed Agents, and I saw that a deployment run's trigger type can be "schedule". What actually kicks off a run like that?**

The deployment's cron schedule fires it. Cron is a time-based way of scheduling work. In the Claude API beta, the type `BetaManagedAgentsTriggerType` records what triggered a deployment run, and the value `"schedule"` is defined with the words "The run was fired by the deployment's cron schedule."

That value is one of two that the type allows. The alternative is `"manual"`, which applies when a run was started manually by creating a session directly against the deployment.